A ski resort's concierge agent quotes lift hours and rental terms from files that the operations staff maintain. To keep the agent from altering them, the developer has been restoring the files from a backup every hour.

Claude Managed Agents (beta) covers this in self-hosted sandboxes. Keep the files in a memory store (files that Anthropic stores and the SDK worker copies into the sandbox) and attach it with `access: "read_only"`. Three protections apply:

- The `write` and `edit` tools refuse changes under the store's directory.
- The worker uploads nothing from that directory.
- The memory-store endpoints reject writes made with the session's `secret`, the per-session credential on the work item.

One gap is local only: `bash` can still modify the files inside the sandbox. Those edits never sync to the store, and the next remote change overwrites them.